`expires_in_seconds=86400` on a Claude Files API upload makes the file temporary, with a one-day life. The count begins at the upload, and the value cannot be changed later. In the Anthropic Python SDK (0.124.0 or later, no beta header):

```python
import anthropic
from pathlib import Path

client = anthropic.Anthropic()
temporary = client.files.upload(
    file=Path("report.pdf"),
    expires_in_seconds=86400,
)
```

Messages referencing the file fail after it expires. Expiry is not a guaranteed-deletion control.